When an author of a Model Context Protocol proposal (a SEP) has not yet found a maintainer to champion it, the file says "None" in the place where that person's `@github-username` would go. That place is the `Sponsor` header field. The link to the proposal's pull request, in the form `https://github.com/modelcontextprotocol/specification/pull/{NUMBER}`, goes in the `PR` field. Both conventions belong to SEP-1850, the PR-Based SEP Workflow of 2025-11-20, a Final process proposal retained as a record of the accepted design.